**A `.md` file reported as `text/plain` in a project**

In a Claude Enterprise Compliance API attachment list, `requirements.md` can show up with `"mime_type": "text/plain"` and the ID `claude_proj_doc_01YnT8sBcWvUtXzQpMkRfDgH`. Entries of this kind are text documents, and they never carry another MIME type. A Word file that claude.ai turned into text on being added to the project lands in the same group. To read one, call Get project document content rather than Download file content. The attachment `type` for all of them is `project_doc`.